One session in a warehouse-operations chatbot costs far more than its neighbors, though the conversation looks ordinary. The logs show that a couple of background refresh calls never completed.

The chatbot relies on keep-alive requests: small Claude API calls that refresh the 5-minute prompt cache, the stored prompt prefix, while a user is away. When one times out, the entry can expire, and the next turn writes the context to the cache again.

Anthropic saw this on Claude Sonnet 5.5 in a triage run with 6-minute pauses before every turn. Two of 39 keep-alive requests timed out. That session wrote 214,000 tokens to the cache, against 80,000 to 85,000 in the other two runs, and cost 38% more than the same run's 1-hour session. The developer can compare cache-write counts in each response's `usage` fields to spot expiry, and weigh the 1-hour setting as the alternative.